The KVM group gives a Linux user permission to use virtualization, which Claude Cowork needs for Claude to run commands on your computer. Add yourself to the group with this command:

```
sudo usermod -aG kvm $USER
```

Afterward, log out and log back in. This step is part of the virtualization setup for Cowork and Unified Claude in Claude Desktop on Linux (beta), alongside KVM hardware virtualization and QEMU.